**Default workspace retention managed at the organization level**

The Claude Console may report that the default workspace's retention is managed at the organization level. An administrator can meet this message when trying to enable 30-day retention for an organization that has legacy zero data retention (Legacy ZDR) on the Claude API. In that case, choose a different workspace on the Data retention page (`platform.claude.com/data-controls/retention`) and enable 30-day retention for that one.